"This document's Claude add-in script is out of date" is a message from Claude for Google Workspace, the beta extension for Google Docs, Sheets, and Slides. It means Google is still serving an older version of the extension to that file. Reload the file and reopen Claude. If the message persists for more than a few minutes, try again later.